**On Optiver's coding tests, did Claude Opus 5.5 actually write better code than Opus 5, or just get there faster?**

It got there with less work. Optiver, a global trading firm, ran both models on its agentic coding suite at high effort, the setting that governs how much a model reasons, checks and explores before it answers. Claude Opus 5.5 matched the judged quality of Claude Opus 5 while taking 31% fewer agent turns and producing 21% fewer output tokens. The reported result is equal quality at the same effort setting, and the gain lies in efficiency. Results on this suite vary more from run to run than on the trading-intern exam Optiver also uses to test models.